**Questions and answers: starting out with the SingleStore plugin for Claude Code**

*Who is behind the plugin, and what does its Verified label mean?*
SingleStore makes it. In the Claude plugin marketplace its developer tier is Verified, a label for plugins from developers whose identity Anthropic has verified. The stated definition concerns the developer's identity.

*Which command connects Claude Code to SingleStore?*
That is `/singlestore-setup`, which makes the connection via the hosted MCP (Model Context Protocol).

*What does setup do besides connecting?*
Its description gives three tasks. The command checks OAuth sign-in, selects an organization, and reports capabilities.

*Is there help for working locally instead?*
Yes. The `/singlestore-local` command is aimed at local development and explains how to run SingleStore Free in Docker.

*How do those two commands differ?*
They differ in target and in kind. `/singlestore-setup` deals with the hosted MCP connection and is described with action verbs: connect, verify, select and report. `/singlestore-local` deals with Docker and is described as giving an explanation of how to run SingleStore Free there.

*Which one should a new user try?*
Someone who wants to sign in through OAuth and work within an organization over the hosted MCP would run `/singlestore-setup`. Someone who wants a local development database in Docker would run `/singlestore-local`.